Going through overnight logs, a support analyst at a language school finds two Zoom failures with the same error number but different wording. She wants to know whether they are the same problem.

They are two different limits. The rate-limits reference in the Zoom Plugin, a partner-built Claude plugin in Anthropic's knowledge-work-plugins repository, shows that both of these Zoom rate-limit errors use code 429 and differ in their message. The per-second error reads:

```json
{
  "code": 429,
  "message": "You have reached the maximum per-second rate limit for this API. Try again later."
}
```

The daily error reads:

```json
{
  "code": 429,
  "message": "You have reached the maximum daily rate limit for this API. Refer to the response header for details on when you can make another request."
}
```

The code alone cannot tell her which happened, so she should read the message. For the daily error, the header to check is `Retry-After`, which gives the datetime when retrying is allowed.